**Anthropic told us our customers should apply to them directly for zero data retention. I assume we still need to run the eligibility check on our side first?**

No, that instruction puts you on a different path. Claude Platform has a check in which a platform tests its own customers ("end customers") against Anthropic's eligibility criteria before offering them zero data retention (ZDR). When Anthropic has told you that your end customers apply to Anthropic directly, you follow the process called "Let end customers apply for zero data retention" in place of that check. Platforms on this path also don't receive Anthropic's eligibility list, so a 404 error from the Claude API request for the list is expected for you.